**Q: So the business overview in the S&P Global Corp Dev tear sheet is just Capital IQ's company blurb dropped in, yeah?**

It isn't. For the Business & Product Overview of the Corporate Development (Corp Dev) tear sheet, the S&P Global tear-sheet skill in Anthropic's financial-services repository tells Claude: "Do not paste the CIQ company summary." CIQ is Capital IQ. The summary is to be rewritten as one paragraph of 4-6 sentences covering:

- core products or services and the problem they solve
- technology or platform architecture, at a high level
- key differentiators and competitive moat
- customer segments
- current strategic direction

The paragraph is written through an acquirer's lens, so that overlaps and complements with the acquirer's own business are easy to spot.